On a whiteboard at a textbook publisher, the plan for a citation-updating agent is a tree: the top agent hands each chapter to a clone, and every clone hands each section to a clone of its own.

Claude Managed Agents (beta) supports the first level of that tree through a `{"type": "self"}` entry in the roster, which is the list of agents that the coordinator (the top agent) may delegate to. A copy spawned from that entry has the coordinator's model, system prompt and tools, with one thing removed: it cannot delegate further. The second level of the drawing is therefore unavailable to these copies. The developer instead writes the `system` prompt so that the coordinator does all the splitting and gives every copy one self-contained task that it can finish alone. If section-sized pieces are wanted, the coordinator delegates sections directly rather than chapters.